Whether Claude is accessed through Amazon Bedrock, its bedrock-runtime variant, Claude Platform on AWS, Microsoft Foundry, the Claude API, or Claude Models on Google Cloud in either the Anthropic managed or Google managed form, automatic summarizing of older context at a token threshold is available with the same status, beta. The feature is named threshold compaction.